**Can I give the advisor its own name or system prompt in Claude Managed Agents? I'd like it to act as a database specialist.**

Not through the advisor's config. In Claude Managed Agents (beta), the advisor is the model that the primary thread consults mid-turn for guidance, and an enabled one has exactly two fields, `type` and `model`. The whole shape is `{"type": "enabled", "model": "<model id>"}`, placed inside the agent's `multiagent` block:

```json
"advisor": {"type": "enabled", "model": "claude-opus-5-6"}
```

There is no field for a name, a prompt or anything else, so the model ID is the only thing you choose when you enable it. The name is fixed by the platform: each consultation runs in a thread called `anthropic.advisor`.